**`"customEndpoint"` for gateway-connected Claude Desktop**

`"customEndpoint"` is an `allowedProviders` value needed for some Claude Desktop users signed in through a Claude apps gateway. If a user's gateway policy delivers settings under the `code` key, their Cowork and Code tab sessions already count as `"gateway"`. For all other users, add `"customEndpoint"` and pin the gateway's URL as `ANTHROPIC_BASE_URL` in the `env` block of Claude Code's `managed-settings.json`:

```json
{
  "allowedProviders": ["gateway", "customEndpoint"],
  "env": { "ANTHROPIC_BASE_URL": "https://claude-gateway.internal.example.com" }
}
```

These entries sit beside the gateway login keys. Restricting sessions with `"gateway"` requires Claude Code v2.1.285 or later.